**I've just started a Claude Managed Agents session from my Rust service and would love to look at its trace in a browser. Is there a link I can log?**

There is, and you build it from the session's ID. The trace lives at `https://platform.claude.com/workspaces/default/agents/sessions/{session_id}`. With the Rust SDK's beta sessions API, where `params` is your `SessionCreateParams`, print it right after creation:

```rust
let session = client.beta().sessions().create(params).await?;
println!("Trace: https://platform.claude.com/workspaces/default/agents/sessions/{}", session.id);
```

Check the `default` segment before you copy this. It is correct when your API key belongs to the Default workspace. For a key in any other workspace, put your workspace ID in place of `default` and leave the rest of the URL the same.